A reading or writing skill that students already have can serve as the starting point for the supports given to below-level students. Claude is instructed to find that skill in the prerequisite standard, when the Learning Commons Knowledge Graph (the standards connector for Claude) names one, and to design the scaffold so that it leads from there to the grade-level task. This bridging instruction is in `references/ela.md`, the English language arts file of Anthropic's `k12-lesson-differentiation` skill.